**`mcpName` in `package.json`**

`mcpName` is the `package.json` property that the MCP Registry (in preview) checks to verify ownership of an npm package. Its value MUST match the server name given in `server.json`, the file describing the Model Context Protocol (MCP) server. It holds the server name rather than the npm package name, as the two different values below show.

```json
{
  "name": "@username/email-integration-mcp",
  "version": "1.0.0",
  "mcpName": "io.github.username/email-integration-mcp"
}
```